**Q: I've got a Node service using the TypeScript Agent SDK. Where in the code should the warm-up go so users don't wait for Claude Code to spawn? An example would help.**

Put the `startup()` call early, for example at application boot, and keep the `WarmQuery` handle it resolves to. When a prompt is ready, call `.query()` on that handle and iterate the messages. This takes subprocess spawn and initialization out of the critical path, since both were paid for upfront.

```typescript
import { startup } from "@anthropic-ai/claude-agent-sdk";

// At boot
const warm = await startup({ options: { maxTurns: 3 } });

// When the prompt arrives
for await (const message of warm.query("What files are here?")) {
  console.log(message);
}
```

In this pattern the options, such as `maxTurns: 3`, go to `startup()`, and the prompt goes to `warm.query()`. If the working directory is still unknown at boot, use the alpha `prewarm()` (v0.3.282 or later).